"I can see a link, but no picture," replies the agent in a landscape-design tool when a client's garden photo and planting list arrive as web addresses. The agent runs on a self-hosted Claude Managed Agents server that sends model calls to a cloud provider.

A `url` source in a user message loads under one condition only: the server calls the Claude API, with no model gateway in between. In any other setup the model gets the bare URL.

The fix is to put the content into the message itself. For the garden photo, replace the `url` source with a `base64` source. The planting list is a document, so it has two options: `base64` works for it too, and `text` is an additional source type for documents.